Two to three strategic AI pilots, in content generation or customer service, are the suggested starting point for a retailer that scores between 16 and 31 points when it rates itself on eight readiness dimensions worth 1 to 6 points apiece. Data infrastructure should be modernized at the same time as those pilots run. The recommendation is Anthropic's, and its Enterprise AI Transformation Guide for Retail names this score range Moderate Readiness.